**Looking up a single rule by its ID**

A translation agency's change log stores the ID of each network rule created for Claude. When someone asks what a logged rule covers, the developer's script downloads every rule and filters for the one it wants.

The Claude Tag API can read one domain entry directly. A domain entry is a rule in a Claude Tag Bundle that allows or blocks requests to named hosts. In the Python SDK, `retrieve` takes the entry's `apr_` ID positionally and the Bundle's `capp_` ID as the `bundle_id` keyword:

```python
client = anthropic.Anthropic()

domain = client.beta.organization.claude_tag.bundles.domains.retrieve(
    "apr_01Tk7mWb4XcQ9dF2yLs8Vn3e",
    bundle_id="capp_011CZkZjLP1cWxj5EtMmdgbq",
)

print(domain.match.hosts)
```

Since both IDs are sent, the log should record both. Reading needs the `read:claude_tag` scope, and the API is a beta for Claude Enterprise organizations only.